Omar supports a finance team's Slack bot. He worries about the case where an analysis dies halfway: the controller would wait in the thread for nothing, or would receive a half-written answer that looks final.

The Claude Cookbook's Slack data analyst bot covers this case while reading a Claude Managed Agents session's event stream. When a `session.status_terminated` event arrives, it posts a notice with a link to the session's trace and returns straight away, without posting a summary or any files. The branch, using the beta Anthropic Python SDK and Slack's Bolt for Python `app`:

```python
for ev in client.beta.sessions.events.stream(session_id):
    if ev.type == "session.status_terminated":
        trace = f"https://platform.claude.com/sessions/{session_id}"
        app.client.chat_postMessage(
            channel=channel,
            thread_ts=thread_ts,
            text=f"Session terminated unexpectedly. Trace: {trace}",
        )
        return
```

This code sits inside the bot's `relay_stream` function. A normal turn ends differently, with `session.status_idle`, after which the summary and the generated files are posted.